Gareth owns the escalation policy for a payments team. He likes the idea of shared notes that grow with each incident, but he doesn't want the severity rules rewritten while he isn't looking.

In the claude-tag-oncall plugin for @Claude Tag, those notes are the oncall memory: one file for the Slack workspace with a section per team. Setup saves it only after a person confirms the setup report. Later, Claude may append dated reference lines itself: a newly available connector, a recurring alert and its usual cause, a Lesson: line an investigation earned, a Routines entry, a hygiene proposal the team declined, or a playbook entry's hit and miss counts. Rules and policy lines are treated differently. Safety rules, alert-investigation exceptions, escalation and severity change only when a person asks and confirms.